**Event sequence for a streamed thinking block**

*Writing a direct HTTP integration with the Claude Messages API, no SDK. Which events make up a thinking block?*

Four kinds, in order. A `content_block_start` opens the block with empty `thinking` and `signature` fields. Then `thinking_delta` events carry the thinking text. A `signature_delta` delivers the signature, which the API uses to verify the block's integrity, and `content_block_stop` closes the block. With the text and signature shortened, it looks like this:

```sse
event: content_block_start
data: {"type": "content_block_start", "index": 0, "content_block": {"type": "thinking", "thinking": "", "signature": ""}}

event: content_block_delta
data: {"type": "content_block_delta", "index": 0, "delta": {"type": "thinking_delta", "thinking": "I need to plan..."}}

event: content_block_delta
data: {"type": "content_block_delta", "index": 0, "delta": {"type": "signature_delta", "signature": "EqQBCgIYAhIM..."}}

event: content_block_stop
data: {"type": "content_block_stop", "index": 0}
```

Both delta types travel inside `content_block_delta` events, so branch on `delta.type`.